**`github_app` is missing on most of my installation events. Is the data incomplete?**

*I expected every link and unlink activity to name its app.*

Nothing is missing. In the Claude Compliance API activities `github_app_installation_linked` and `github_app_installation_unlinked`, returned by `GET /v1/compliance/activities`, the `github_app` field is only set when the installation belongs to the Claude Approvals GitHub App, and then it reads `claude_approvals`. An absent field tells you the installation belongs to the Claude GitHub App. The field is optional, and the schema allows `"claude_approvals"`, `"unspecified"` or null. When sorting events by app, treat `claude_approvals` as the Claude Approvals GitHub App and an absent `github_app` as the Claude GitHub App.